**Q: I came across "AI CRM by MakeBox" while looking at add-ons for Claude. What is it, in plain terms?**

AI CRM by MakeBox is a plugin listed in the Claude marketplace. Its listing describes the purpose in one line: "Work with an authorized CRM location through MakeBox MCP." CRM stands for customer relationship management. The plugin operates on a CRM location that has been authorized, and MakeBox MCP is the route through which it does that work. The package includes a connector named Makebox Crm along with components such as ai-crm-overview, ai-crm-setup, ai-crm-team and ai-crm-operator. It is added through the "Add to Claude" button on its marketplace page.